# The `ultra` option of `/code-review` in Claude Code

`ultra` is the option of Claude Code's `/code-review` command that runs a cloud review, and the cloud review requires a claude.ai account. Version 2.1.172, released June 10, 2026, kept the option visible for users who weren't signed in to claude.ai. It appeared together with an explanation of the account requirement, so seeing `ultra` listed did not mean the review could run without an account.